A disabled **Link** button on Claude's **Organization settings > Git providers** page means that GitHub account can't be linked yet for Claude Tag. The button's tooltip names the reason, such as not being an owner of that GitHub organization. A **Needs permissions** status is a different signal: the Claude GitHub App installation has a pending request, and **Review permissions** takes you to github.com to approve it.